**Five business functions compared as sites for an AI pilot**

A pilot project is a limited first deployment, and Anthropic's Enterprise AI Transformation Guide holds that successful AI transformation begins with a few clear ones aligned to business objectives. To help companies map high-impact use cases, it names five key and popular functional areas that teams at Rakuten, Intuit, Thomson Reuters and Amazon chose for their pilot projects.

| Function | What AI does there, according to the guide | Anthropic product named |
|---|---|---|
| Engineering | Assists with code generation, reviews and debugging, plus more robust tasks such as feature prototyping and code migrations | Claude Code |
| Legal | Automates contract review, drafts standard documents and synthesizes research from multiple sources | None |
| Marketing | Supports content creation, campaign optimization and cross-channel performance analysis | None |
| Finance | Streamlines analysis, automates reporting and improves forecasting accuracy | Claude for Financial Services |
| Customer support | Powers intelligent chatbots while teams build AI-enhanced product features | None |

Two rows come with a product example. Claude Code appears as an agentic coding solution, and the guide says that engineering teams undergo fundamental changes in their software development lifecycles as such tools take on this work. Claude for Financial Services appears as an example of agentic tooling for finance functions.

The guide does not rank the five areas. Each one offers different opportunities depending on a company's current pain points and its potential for sustained improvement. The advice is to identify where AI can deliver meaningful improvement and to start there, rather than attempt to transform everything simultaneously.